**Picking a model for my agent: is that an environment setting?**

*The environment is where my Claude Managed Agents agent runs, so I went looking there for the model choice. Nothing obvious. What am I missing?*

Look at the agent config instead. In Claude Managed Agents, the model is set there, and so is the system prompt. The same config also lists the agent's tools and skills, which makes four things in one place: tools, skills, model and system prompt. That config is versioned and can be reused from one run to the next.

The environment config has a different job. It describes the sandbox where the agent's tools execute, and several agents can share it.